Four frequent failures in Zoom Video SDK for Windows apps each have a one-line remedy. A developer who sees error 8 puts `Sleep(200)` between calls, and one who sees error 2 moves the subscription into the `onUserVideoStatusChanged` callback. Silent callbacks are solved by adding a message loop, while an abstract class error goes away once all 80+ delegate methods are implemented. These pairings form the quick-fixes list at the end of the "Common Issues" guide in the Zoom plugin from anthropics/knowledge-work-plugins.